Getting the Claude Customer Support Agent quickstart deployed involves connecting its repository through GitHub or another preferred provider, editing a YAML file, and deciding between a new service role and an existing one. Environment variables are then entered under "Advanced settings", and the "Save and deploy" button starts the deployment. The whole sequence begins with "Create new app" and takes place in AWS Amplify, which is selected from the AWS Console.